**Q: `--admin` and `--scope "org:admin"` on `ant auth login` are aliases, correct?**

They aren't. Both request the `org:admin` scope, which lets a token manage a Claude Console organization, but the results differ. `--admin` is additive: the sign-in asks for the scopes it already requests, plus `org:admin`. Passing `--scope "org:admin"` gives a token that manages the organization and can't call Claude.

```bash
ant auth login --profile admin --admin
# fallback:
ant auth login --profile admin --scope "org:admin"
```

The standard admin sign-in uses `--admin`. Move to the second form when the first fails with the message `This organization doesn't allow signing in without an API key`. In that case, rerun the sign-in commands, including the `export` of `ANTHROPIC_AUTH_TOKEN`, with the flag replaced.